**Q: Zoom's API says "404 User not found" for my own email address. I'm signed in through a User OAuth app. What am I doing wrong?**

Most likely the request names the user where it should say `me`. The common-fixes table in the partner-built Zoom plugin (anthropics/knowledge-work-plugins) says that for a "404 User not found" error you check how the `me` keyword is used, and that User OAuth apps should use `me`. The keyword goes in the URL path in place of a `userId` or email. The plugin's common-errors reference ties this mistake to Zoom error code 1001 and shows both forms:

```javascript
// WRONG (User OAuth app)
fetch('https://api.zoom.us/v2/users/user@example.com', {
  headers: { 'Authorization': `Bearer ${userToken}` }
});

// CORRECT (User OAuth app)
fetch('https://api.zoom.us/v2/users/me', {
  headers: { 'Authorization': `Bearer ${userToken}` }
});
```